# Two failure modes before the Claude Agent SDK: the OffDeal case

Anthropic's case study of OffDeal, an AI-native investment bank that advises founder-led businesses on selling their companies, describes two separate problems in the system that the firm ran before it adopted the Claude Agent SDK. One was brittleness, and the other was lack of context.

Brittleness came from the architecture. Every workstream had its own dedicated agentic workflow: one built seller lists, another built buyer lists, a third created confidential investment memorandums, and so on. CEO Ori Eldarov did not fault the individual steps. "Each individual API call was smart," he explained. "But because we had to define the best way to solve a certain problem in advance, if we came across a problem outside the predefined instructions, the models did very poorly." Growth made this worse. OffDeal was growing fast, and each change to a standard operating procedure broke the workflow that corresponded to it.

Context was the deeper constraint. A single deal can involve more than a hundred million tokens of relevant information, made up of buyer profiles, past transactions, financial documents and market data. Eldarov's diagnosis was that "the gap was coming not from the model intelligence, but from context, lack of context."

OffDeal's answer at the time was a long-context model from another provider. The team placed the full context into each call, choosing this over RAG (retrieval-augmented generation) in order to preserve accuracy. The method worked up to the million-token limit, and once the team hit that limit the API calls simply failed. A deal that involves more than a hundred million tokens exceeds such a limit more than a hundredfold.